**Questions and answers about the scope of neimo.**

*What kind of question is neimo. meant for?*
neimo. is a plugin from k-ID in the Claude marketplace. Its listing presents it as a way to get answers to kids' privacy or age-assurance questions, and says that the law is cited in those answers.

*How many markets does it cover?*
The listing gives the figure as 200+ markets. The same number appears in both the tagline and the fuller description.

*Which topics fall within its range?*
Five are named. neimo. handles questions on enforcement, advertising limits, data protection, parental consent and age thresholds, in each case as part of children's digital safety.

*How many tools does the plugin list, and what are they called?*
There are 15. In the order that the listing gives them, they are:

1. `compare_regulations`
2. `discover_sections`
3. `fetch_source_content`
4. `get_metric_glossary`
5. `lookup_legal_horizons`
6. `lookup_market_insights`
7. `lookup_online_safety_resources`
8. `lookup_recent_updates`
9. `lookup_regulation`
10. `lookup_regulation_events`
11. `lookup_state_laws`
12. `market_profile`
13. `search_kb_semantic`
14. `search_primary_sources`
15. `submit_feedback`

*Do the tool names match the five topics one for one?*
They do not. None of the 15 names refers to age thresholds, parental consent, data protection, advertising limits or enforcement. Most start with an action, such as compare, discover, fetch, get, lookup, search or submit, and `market_profile` is the one name that does not start with an action.